**`orgPluginSettings`: record form and array form**

`orgPluginSettings` had its record form deprecated for third-party (3P) deployments in Claude Desktop v1.40609.0 (2026-08-27), with acceptance until October 7, 2026. After that, an invalid entry was to make that tool policy unavailable until rewritten. The Setup window's configuration exports and the published bootstrap JSON schema switched to writing the array form. Desktop versions before 1.15200.0 read only the record form and did not enforce plugin tool locks when given the array, so the fleet had to be updated past 1.15200.0 before an exported configuration using the array was deployed.